A film post-production studio's job saves stand-in records but never loads them again, so one control reports "missing event" on every run. In the Claude Compliance API's daily Security posture check, those placeholders feed into later comparisons with the Security posture endpoint.

Follow `oauth_conditional_access` over two runs:

- Run 1, the first run for the organization: no Activity Feed activity is stored, and the response has an `attestation` with `state` `review_due`. That is row 10, Look into. Being a first run, it stores a placeholder at once, with no review.
- Run 2: the response is unchanged. The decision table now reads the placeholder as an `attested` activity at that `attested_at`, so the control fits row 5, Expected. The attestation is not in effect, and you act once on `review_due`.

The job therefore has to load placeholders before choosing each control's row.